A developer at a data analytics company has two jobs. One is a chat box that sends a question to Claude and shows the reply. The other is an assistant that keeps state while working in a cloud sandbox she does not want to operate herself. She searches a single reference page for both and finds only the first.

The two jobs are documented separately. The Messages API reference, at `https://platform.claude.com/docs/en/api/messages/create`, is the complete specification for direct model interactions, and it fits the chat box (`POST /v1/messages`).

The Claude Managed Agents reference, at `https://platform.claude.com/docs/en/managed-agents/sessions`, covers three sets of endpoints, all in beta. Agents (`POST /v1/agents`) define reusable, versioned agent configurations. Sessions (`POST /v1/sessions`) run stateful agent sessions in managed cloud sandboxes. Environments (`POST /v1/environments`) configure sandbox templates for those sessions.